Customers of a no-code chatbot builder pick a Claude model from a dropdown. The developer wants to add a "skip reasoning" switch beside it and plans to wire the switch identically for every model.

A single rule won't cover the list. On Claude Platform, whether thinking can be turned off is specific to each model, and so are the effort levels at which that is possible. The developer needs to check both points for every model in the dropdown, using Anthropic's "Thinking types by model" reference, and offer the switch only for combinations that allow it.

Simply dropping the `thinking` parameter isn't a universal off switch either. On Claude 5 and later models and Claude Mythos Preview, omitting it leaves thinking on. On other models, such as Claude Opus 4.6, omitting it means thinking is off.